**`keySource` in broadcast messages (TypeScript)**

`keySource` tells sibling copies of an MCP App widget in Claude whether an election key came from the server or from a client `Date.now()` fallback. Because siblings learn about each other only through `BroadcastChannel` messages, the field belongs in three places: the payloads sent by `announce()`, the `born` reply to a `hello`, and the value type of the `peers` Map that stores what each sibling sent.

```ts
type KeySource = "server" | "client";

const peers = new Map<string, { orderKey: number; seq?: number; instanceId: string; keySource: KeySource }>();

function announce() {
  channel.postMessage({ type: "hello", instanceId, orderKey, seq, keySource });
  channel.postMessage({ type: "born", instanceId, orderKey, seq, keySource });
}
```